"Is it a panel, or does it take over the whole screen?" A product manager at a corporate training company hears this from her engineers after pitching an add-on for live video sessions, and she realizes she doesn't know what shapes such an add-on can take.

The Zoom plugin's In-Meeting Apps guide, part of Anthropic's knowledge-work-plugins repository, distinguishes five types of Zoom App, meaning an app that runs inside the Zoom client during meetings. A sidebar app is a panel alongside the meeting. An immersive app uses the full-screen Layers API. Camera mode is a virtual camera overlay. Collaborate is a shared-state app. A background app runs without visible UI. The guide pairs each type with its own key APIs, so picking one of the five tells her engineers which calls to look at first.